**Runbook review: collecting CA fingerprints for a Claude Enterprise MCP tunnel**

An engineer submitted this draft for the tunnel check, the part of the compromise response in which the certificate authorities (CAs) that a tunnel should have are listed and compared with the tunnel's page.

> 1. Print the CA fingerprint of each running install.
> 2. Where installs share a cluster or host, print one of them.
> 3. Skip any install that prints nothing.
> 4. The Owner revokes whatever is missing from the list. We can add it back later.

**Line 1.** Remove the word "running." Stopped installs of the tunnel belong on the list too. Also note that a host added to a deployment uses the CA of its first host.

**Line 2.** Sharing a cluster or host exempts nothing, so every install gets printed. State how to target each one: on Helm, use that install's own name and cluster context, and on Docker Compose, use its own deployment directory.

**Line 3.** Empty output calls for an extra entry, because the proxy can use an old CA that the command doesn't print. If an install that has ever connected to this tunnel prints nothing, or prints a fingerprint that an Owner can't find under **Certificates**, take the old fingerprint from your records and add it. The Owner helps with this step.

**Line 4.** This treats revocation as cheap. Once a CA is revoked, requests fail immediately on any install still using it, and they keep failing until an Owner adds the CA again or it is replaced. Adding it back is not always allowed either: a CA whose key could be exposed must never be added again.